One user profile for your whole application is an arrangement that needs a prior conversation when you offer Enterprise Frontier Safeguards (EFS) on Claude Models on Google Cloud (Anthropic managed) or Claude Platform on AWS. User profiles are part of onboarding customers to EFS. If you want a single profile to cover the application, ask your Anthropic account team, and do so before you create any user profiles at all.